To get rid of one particular chat on a Claude consumer plan (Free, Pro or Max, for example), start by opening that chat. The conversation's name is shown at the top of the screen, and clicking it brings up a set of options. The one that removes the open conversation is labeled "Delete", and it appears alongside "Rename".